**Event-based hook organization and file references**

Event-based organization is a Claude Code plugin pattern that gives every hook event type its own file, such as `pre-tool-use.json`, `post-tool-use.json` and `stop.json`, with `hooks.json` combining them. The plugin-structure skill (plugin-dev plugin, anthropics/claude-plugins-official) sketches the combination like this:

```json
{
  "PreToolUse": ${file:./pre-tool-use.json},
  "PostToolUse": ${file:./post-tool-use.json},
  "Stop": ${file:./stop.json}
}
```

Claude Code doesn't support these file references, so the sketch does not work as written. A build script has to combine the files.